**What error handling belongs around sending a custom tool result to a Managed Agents session? Catch everything, or nothing?**

Catch one type. In Claude Managed Agents (beta), the server can refuse a late `user.custom_tool_result` with a 400 once it has archived the thread that made the call. Log `error.message`, continue the event loop, and let other errors propagate. In Python:

```python
try:
    client.beta.sessions.events.send(
        session.id,
        events=[{
            "type": "user.custom_tool_result",
            "custom_tool_use_id": event.id,
            "content": [{"type": "text", "text": result}],
        }],
    )
except anthropic.BadRequestError as error:
    print(f"Answer to {event.name} refused: {error.message}")
```

TypeScript's `catch` receives every error, so begin it with `if (!(error instanceof Anthropic.BadRequestError)) throw error;` and log the refusal after that line.